How much Claude Agent SDK usage a Claude Team member has covered each billing cycle comes down to the seat that person holds. Premium seats come with $100 and Standard seats with $20, so two colleagues on one Team account may see different amounts. Both figures are values of the Agent SDK monthly credit, the per-user allowance offered to eligible Team plan users from June 15, 2026.